**Worked Example: Building a Zoom Authorize URL**

This example follows the zoom-oauth skill from the partner-built Zoom plugin in anthropics/knowledge-work-plugins. A developer is sending users to Zoom's authorize endpoint, which returns an authorization code to the app's redirect URI.

**First version.** The developer starts with basic authorization. It names no scopes (the permissions being requested), so the build flow defaults apply.

```
https://zoom.us/oauth/authorize?response_type=code&client_id={CLIENT_ID}&redirect_uri={REDIRECT_URI}
```

**Second version.** Some permissions are essential to the app and others are not. Zoom's granular scopes can be optional, meaning the user chooses whether to grant them. Advanced authorization sets custom scopes per request:

```
https://zoom.us/oauth/authorize?client_id={CLIENT_ID}&response_type=code&redirect_uri={REDIRECT_URI}&scope={required_scopes}&optional_scope={optional_scopes}
```

**Third version.** Later the app needs more permissions from users who have already granted some. Adding `include_granted_scopes` includes the previously granted scopes alongside the additional ones:

```
https://zoom.us/oauth/authorize?...&include_granted_scopes&scope={additional_scopes}
```

**Two failures during testing.** The first attempt fails with error 4709, redirect URI mismatch, which the skill calls the most common OAuth error. The configured URI ends in a slash and the request's `redirect_uri` does not. The two must match exactly, trailing slash included, so the developer corrects the parameter.

On the next attempt the developer receives a code, pauses for ten minutes and then tries to use it. Zoom answers with error 4733, code is expired. Authorization codes last 5 minutes, and the remedy is to restart the flow. Had the error been 4734, invalid authorization code, the fix would have been to regenerate the code.